An agent may need a security check on file edits, an audit of MCP tools, and a log that ignores tool names, all before tools run. The Claude Agent SDK handles this with three matcher entries under one event: `Write|Edit|NotebookEdit`, the regex `^mcp__`, and an omitted matcher. Below is the TypeScript form under `PreToolUse`, with placeholder names for your callbacks. Python builds the same entries with `HookMatcher`, for instance `HookMatcher(matcher="^mcp__", hooks=[mcp_audit_hook])`.

```typescript
const options = {
  hooks: {
    PreToolUse: [
      { matcher: "Write|Edit|NotebookEdit", hooks: [fileSecurityHook] },
      { matcher: "^mcp__", hooks: [mcpAuditHook] },
      { hooks: [globalLogger] }
    ]
  }
};
```